**Briefing: Where Humans Act in Facebook Posts Skills - Automations.app**

**Subject.** Facebook Posts Skills - Automations.app appears among the plugins in the Claude marketplace. Its listing counts 12 Agent Skills for organic Facebook Page posts. The areas it names run from editorial briefs, captions, calendars, link previews and accessible visuals to approval packets, post inventory, insights, format reviews, comment drafts, experiments and weekly reports.

**Focus.** Two of those areas, approval packets and comment drafts, correspond to skills whose descriptions explicitly assign a role to a person.

**Approval packets.** The listing says that `facebook-post-approval-packet` will "Prepare an exact organic Facebook Page post handoff that a human can review and publish in their authorized composer." The skill's job ends with the handoff. Reviewing the post and publishing it fall to the human, who works in the composer that they are authorized to use.

**Comment drafts.** For replies, the relevant skill is `facebook-post-community-response-triage`. It works on comments that are supplied to it from owned organic Facebook Page posts, triages them, and drafts responses that the listing calls "human-reviewed, privacy-respecting replies." What it produces is a draft reply, with human review built into the description.

**Shared limit.** Both skills are restricted to organic Page posts. The listing rules out Ads, Reels and publishing for each of them, so neither the approval packet skill nor the triage skill is intended to publish anything.